One cell in an eight-language support table reads N/A: the tool runner for cURL. A developer sending requests with cURL still gets help with the Messages API and with Managed Agents, which is in beta, just as a Java or C# developer does. The beta tool runner is covered only for Ruby, PHP, Java, Go, C#, TypeScript and Python. This table describes the coverage of the `claude-api` Agent Skill, which supplies Claude with Claude API reference material.